# Runbook: bringing Claude to an additional AWS region on Amazon Bedrock

Use this runbook when an application that calls Claude on the `bedrock-runtime` endpoint starts running in another AWS region. Several things on Bedrock differ from one region to the next.

**Availability and access.** Anthropic models are not offered uniformly across regions, so check AWS's documentation on model availability by region first. Access to Anthropic models is requested in the AWS Console under Bedrock > Model Access.

**Callable identifiers.** An inference profile ID is a routing prefix plus the base model ID, for example `global.anthropic.claude-opus-5-6`. Print the ones you can call from the target region, replacing `us-west-2` with it:

```bash
aws bedrock list-inference-profiles --region us-west-2
```

AWS's Anthropic model cards also list each model's inference profile IDs with the regions where they work. AWS adds prefixes as a model ages, so a card may differ from Anthropic's table of prefixes.

**Unprefixed IDs.** Search the configuration for bare base IDs such as `anthropic.claude-opus-5`. A model card can show regions where a base ID works by itself, but most regions answer with HTTP 400 and a message like "Invocation of model ID anthropic.claude-opus-5 with on-demand throughput isn’t supported. Retry your request with the ID or ARN of an inference profile that contains this model." Add a prefix that the model takes.

**Data retention, if you call Claude Opus 5.6.** This model requires 30-day retention unless Anthropic or AWS has confirmed the account for zero data retention. The retention setting applies account-wide in each region where you set it, so inspect the new region, and check whether the project has its own setting. Where an unconfirmed account has retention on already, for instance to use Claude Fable, Opus 5.6 prompts and responses are retained too.